Some tools on a remote Model Context Protocol (MCP) server don't require an account, even when the custom connector is set to "OAuth." To have those tools work in Claude right away, look under Other options while adding the connector, open the three-dot menu, and enable the setting called "Sign in when needed."